With nothing stored yet, there is no trend to draw and no week-over-week comparison to make, so the comparison is left out and the trend panel carries a one-sentence notice that history has not started. Past days are loaded in bulk a single time, when the dashboard is created. Subsequent runs add only their own production day, and repeating an earlier day replaces its keyed record. These limits on back-fill come from the live-dashboard rules of the Claude for Manufacturing plugin.